**Route exposure warning for Claude Enterprise MCP tunnels**

A route opens an entire internal host and port. In a Claude Enterprise MCP tunnel, each path served there becomes reachable by Claude and also by any process able to reach the tunnel stack's proxy. The entry `docs: http://docs-mcp.example.corp:8080` therefore exposes every path on port 8080 of that host. Only two kinds of targets belong behind a route: MCP servers that require OAuth, and the authorization server for those MCP servers when sign-in needs it.